**Tools for comments and threads in a Claude social media integration**

Comments and threads account for six of the tools in a social media scheduler that connects to Claude. Three of the names mention only comments: `create_comment`, `list_comments`, and `delete_comment`. The other three mention a thread: `comments_add_comment_to_thread`, `comments_resolve_thread`, and `delete_thread`. Claude's marketplace shows all six in the tool list for Typefully - Social Media Scheduler.